**With the old V2 sessions in the TypeScript Agent SDK, did I have to resend the chat history for every follow-up?**

No. A V2 session kept its context across exchanges, so earlier turns carried into later ones. To continue, you called `send()` again on the same session and iterated `stream()` again:

```typescript
await using session = unstable_v2_createSession({
  model: "claude-opus-4-7"
});

await session.send("What is 5 + 3?");
for await (const msg of session.stream()) {
  // first answer
}

await session.send("Multiply that by 2");
for await (const msg of session.stream()) {
  // second answer
}
```

The second message depends on the first answer, and the session supplies that context. This pattern runs on Agent SDK 0.2.x or earlier. Version 0.3.142 removed V2, and multi-turn conversations now pass an `AsyncIterable<SDKUserMessage>` to `query()`.